The pip install of tau2-bench, as given in the setup guide for Anthropic's Picking the Right Model workshop, uses a fresh virtualenv so that tau2's pinned dependencies do not conflict with the global Python:

```bash
git clone https://github.com/sierra-research/tau2-bench
cd tau2-bench
python3 -m venv .venv
source .venv/bin/activate
pip install -e .
```

pip may print a red `ERROR: pip's dependency resolver...` block about unrelated packages. The guide says to ignore it, provided the last line reads `Successfully installed ... tau2-1.0.0`.